A museum-shop supplier asks why one product blurb came out oddly, and while looking into it the developer of the merchandising tool wants to see whether that single call reached Anthropic tagged with the supplier.

On the Claude API, the Logs page in the Claude Console (platform.claude.com/messages/logs) allows this spot check. The tag is a user profile ID, the `uprof_` value that attributes a request to one end customer. The developer opens the request on the Logs page, and if it carried an ID, the ID appears as **User profile**.

The page has limits. It lists Messages API requests from the last 30 days only. Batch, Claude Code, Claude Agent SDK and Claude Managed Agents requests aren't listed. A blurb written in an overnight batch, or one older than 30 days, won't be found there, and the response itself doesn't repeat the ID.